**How to sequence donor thank-you letters with Claude, following the Claude Academy nonprofit example**

The Claude Academy tutorial "Claude for nonprofits in action: AI policy" follows a development associate who needs thank-you letters for her nonprofit's donors. Her organization has an AI use policy, and the steps below reproduce the order of work that the tutorial shows.

1. **Hold the list back at the start.** The associate begins with questions, while the donor list is still unshared and her tools are still unconnected.
2. **Get a policy check with every question.** Claude goes to the organization's AI use policy each time she asks. The check is repeated across her questions and is not a single lookup at the beginning.
3. **Hear what the policy says.** Claude relays the content of the policy to her before she takes either action.
4. **Connect the tools and share the list.** With the policy's content in hand, the associate connects her tools and provides the donor list to Claude.
5. **Let Claude draft.** Claude writes a thank-you letter for each donor on the list.

The drafting in step 5 depends on the list from step 4, and step 4 comes after the checks in steps 2 and 3. The result in the tutorial is one draft per donor, produced from a list that reached Claude after the organization's own policy had been consulted.